**Gap analysis: can an existing sandbox image serve a self-hosted Claude Managed Agents server?**

An image built for workers on Anthropic's hosted Managed Agents service is a candidate for a self-hosted server, but it has to be checked first. The sandbox image is what each session's container starts from, and the worker inside it runs the agent's tools. Fill in one row at a time.

| Area | What the self-hosted server's workers need | Gap if |
| --- | --- | --- |
| Git | Version 2.38 or later | The image has an older Git or none |
| Utilities | `curl`, `jq`, and ripgrep | Any is absent. The worker's `grep` tool searches with ripgrep |
| `nc` (Kubernetes only) | Support for `-z`, `-w`, and IPv6 | An option is missing. The sandbox's startup checks use `nc` |
| Shell settings | `histchars`, `HISTFILE`, `INPUTRC`, and `TERMINFO` | Any isn't configured |
| Repository script | `/usr/local/bin/cma-with-repositories` | It is missing or not executable |
| Egress script | `/usr/local/bin/cma-with-egress` | It is missing or not executable |

Both scripts come from the server's release archive under different names. The repository script is a copy of `image-build/with-repositories.sh`, and the egress script is a copy of `image-build/with-egress.sh`.

Installing them isn't enough, because they must also run before the worker does:

```bash
cma-with-egress cma-with-repositories ant beta:worker run ...
```

An image that runs the archive's `kubernetes/sandbox/worker.sh` needs no such prefix, since that script already launches the worker this way.

Give the repository row the closest look. `cma-with-repositories` clones the repositories for one session. When a worker starts without it, the session goes ahead with no repository and the client receives no error, so a test that only watches for API errors passes while the gap remains.